Dan builds fences. In spring he priced a cedar job, the customer went quiet, and months later she called to accept at the old number after lumber had gone up.

The structure in the proposal-builder skill, from Anthropic's Small Business plugin, addresses this at the top of the page. The header carries the owner's business name and contact, the customer's name and contact, the date, a proposal number and a validity date. The skill's reason for the validity date is that it protects the owner when material prices move.

A later section named "Terms" picks the matter up again. It covers the deposit, the payment schedule, the change-order process, the warranty and the validity window. In Dan's next proposal, the expiry would therefore appear in two places: as a date in the header and as a window among the terms.